SDK-Rendered is the custom UI approach for the Zoom Meeting SDK on Windows that uses `ICustomizedVideoContainer`: the SDK renders the video and the developer controls the layout. According to the Meeting SDK (Windows) skill of the Zoom plugin in Anthropic's knowledge-work-plugins repository, it is the right choice when a developer just needs a meeting window with a custom layout or wants to add their own toolbar and controls around the video. The skill also recommends it when development speed matters and when there is no need to touch the video pixels.